A Kubernetes pod calling the Claude API through Workload Identity Federation (WIF) needs a JWT on disk that is renewed ahead of its expiry and carries the audience and lifetime its federation rule expects. In the pod spec fragment below, the token lands at `/var/run/secrets/anthropic.com/token` on a read-only mount, with an `expirationSeconds` of 600.

```yaml
spec:
  volumes:
    - name: anthropic-token
      projected:
        sources:
          - serviceAccountToken:
              audience: https://api.anthropic.com
              expirationSeconds: 600
              path: token
  containers:
    - name: app
      image: your-registry/inference-worker:latest
      volumeMounts:
        - name: anthropic-token
          mountPath: /var/run/secrets/anthropic.com
          readOnly: true
```

Writing and rotating that file is the job of the `serviceAccountToken` projection.